**Is there something in the Claude marketplace for getting at Intercom data?**

Yes. The Claude marketplace on claude.com lists an Intercom connector, and its page describes it as "Access to Intercom data for better customer insights." The listing has an "Add to Claude" option, which opens in a new tab. Behind the connector is the Intercom MCP Server, which the listing says gives AI tools access to customer data held in Intercom, namely conversations, tickets and user data. The listing's address is https://claude.com/marketplace/plugins/intercom-connector.